Tomás teaches a weekend coding club, and he wants the members' laptops ready before they write a program that gives Claude a dice-rolling tool. Last time, half the session went to installing things.

He plans to follow Anthropic's quickstart "Build your first MCP server for Claude", which asks for four things:

- **Node.js 18 or later.** Running `node --version` shows what is installed. The steps were verified with Node.js 22.
- **npm**, which is included with Node.js.
- **Claude Code**, Anthropic's command-line coding tool, installed and signed in. It connects to the server and calls the tool in the last part, and `claude -p` needs a signed-in account to send the prompt.
- **Two terminal windows.** One keeps the MCP server running, and commands go in the other.

Tomás sends that list out ahead of the session.